A student's recipe helper, written in Python against Claude on Amazon Bedrock, displayed replies by grabbing the first piece of each response. That worked until he added tools, the functions that Claude can ask his code to run. After that, the display line began failing on some replies.

His code assumed that the first content part is always text. A response from Claude is made of parts, and a sturdier way to get the readable text is to go through all of them, keep those that contain a `"text"` key, and join them with newlines:

```python
text = "\n".join([p["text"] for p in parts if "text" in p])
```

Here `parts` is the list of content parts from the response. The `if "text" in p` condition skips anything that is not text, and the join collects every text part, wherever it sits in the list.